**Review questions for a grade 1 differentiation plan**

These questions help check a grade 1 English language arts plan against the ELA reference of Anthropic's `k12-lesson-differentiation` skill (repository anthropics/k12-teacher-skills). They assume the teacher specified no tiers, scope or text of their own choosing and had no formative data.

**Were the unspecified settings filled with the defaults?** The plan should use below, at and above tiers and cover the full lesson, with every phase and the exit ticket included.

**Do all students read the same text?** They should. The default is one grade-level text across all tiers, and it is never substituted.

**Does the Below tier allow for decoding trouble?** For K–2 the reference says that phonics or decoding gaps are possible. It tells Claude to provide comprehension scaffolds as concurrent supports and to list read-aloud permission as a teacher-side option, meaning a support the teacher provides and not one printed on the task. Claude is also told to check whether a foundational literacy flag, defined in rule R3.5, is warranted.

**Do the scaffolds fit the lesson's main skill?** Without formative data, the assumed gap lies in the most proximal prerequisite, the closest one, for the lesson's primary literacy skill. A comprehension-focused lesson points to vocabulary and fluency. A writing-focused lesson points to organizational and sentence-level structure.

**Is the teacher plan running long?** Inspect the Worksheet tasks line, where the plan lists what is printed in each tier's student material. The reference reports that the most common overrun is a Worksheet tasks line that restates student-material content when it should only name it.